**Yellow warning in a Tres wallet upload**

A yellow ⚠️ mark beside a wallet being onboarded to Tres Finance is how Claude flags a wallet that is already present there. It does not block the upload. Claude carries on, since the API updates the wallet that already exists. The rule is written into tres-wallets-upload, the onboarding skill in the TRES Finance plugin for Claude Code.